**What happens to Compliance API access if our customer-managed encryption key becomes unusable for a while?**

While the key cannot be used, Anthropic's Compliance API does not serve the transcript content of local sessions, which are the sessions on users' machines. Requests for that content return 503 Service Unavailable.

Session metadata is still listed during that time. Your integration can therefore see that a session exists and still be unable to read its transcript. If an export job meets this mix of working session listings and 503 responses on local transcript content, check the state of your organization's customer-managed encryption key.